**Giving Claude file viewing and editing in a request**

A developer who wants `claude-opus-5-6` to inspect and edit files can enable that with a two-key dictionary in the `tools` argument of `client.messages.create` in the Python SDK. One key selects the tool version and the other names the tool. Setting `type` to `text_editor_20250728` and `name` to `str_replace_based_edit_tool` yields the text editor tool of the Claude Messages API.

```python
client = anthropic.Anthropic()

editor = {"type": "text_editor_20250728", "name": "str_replace_based_edit_tool"}

response = client.messages.create(
    model="claude-opus-5-6",
    max_tokens=1024,
    tools=[editor],
    messages=[{"role": "user", "content": "Can you fix the syntax error in my code?"}],
)
```